**Q: I work on single-cell data and heard that Anthropic's bio-research plugin has something on projecting new samples onto an already trained model. Where is it, and what does it cover?**

Look in the scvi-tools skill of the bio-research plugin, which lives in Anthropic's `anthropics/knowledge-work-plugins` repository on GitHub. The file is `bio-research/skills/scvi-tools/references/scarches_mapping.md`, titled "Reference Mapping with scArches". It explains how to use scArches (single-cell architecture surgery) to map query data, meaning your new cells, onto pre-trained reference models without retraining from scratch. Its first workflow maps a query to a pre-trained reference, and its second uses a scANVI model to transfer cell type labels from the reference to the query.